**What administrators use `modelOverrides` for**

The `modelOverrides` setting in Claude Code, which maps Anthropic model IDs to provider-specific model IDs, is a routing tool for administrators. They apply it on three platforms: Amazon Bedrock, Google Cloud's Agent Platform and Microsoft Foundry. With it, each model version can be pointed at one specific inference profile, version name or deployment. The reasons for doing so are governance, cost allocation and regional routing.